**Q: I'm using Claude through Vertex AI. If I cache a document this morning, will it still be cached when my users come back after lunch?**

Don't count on it. According to the Claude Academy course "Claude with Google Cloud's Vertex AI", the Claude prompt cache has a short lifespan and only lives for 5 minutes.

Prompt caching saves the processing work Claude does on your input so that a later request with exactly the same content can reuse it. A gap of several hours is far longer than that 5-minute lifespan. The feature suits activity within a short timeframe, such as a user continuing a conversation, referring to the same document repeatedly, or iterating on a prompt.